**Q: How do I sign Claude out of a connected service but keep the option to sign back in later?**

Disconnect the connector. Go to claude.ai/customize/connectors/yours, select the connector, and choose **Disconnect**, which is either on the page or in its three-dot menu. That signs Claude out of the service. The connector's page then shows **Connect**, which you can select to sign in again later. Turning off the connector's toggle in a chat is different: it stops Claude from using the connector there, but Claude stays signed in to the service on your account.